After a laptop crash, Priya wants her on-call agent to ask the incident server which things it was watching, and she cannot find a method for that. Her agent uses Events, the Model Context Protocol (MCP) extension that lets a client subscribe to upstream happenings, defined in SEP-3415 (created 2026-10-05, status Final). The missing method is deliberate. In all three delivery modes (poll, push and webhook) the client owns the subscription state, and nothing lists subscriptions on the server.

Priya's agent therefore keeps its own registry of subscriptions and their cursors, the opaque positions that mark where delivery resumes. On restart it walks that registry. For webhook subscriptions it calls `events/subscribe` again, which is idempotent and safe to repeat. For poll and push subscriptions it resumes `events/poll` or `events/stream` with the stored cursors. Server-side state can be rebuilt this way at any time.